# Worked example: a Claude Code pilot across all organizations in Claude for Government

Dana, a tenant administrator, wants the directory group "Dev Pilot" to have Claude Code in every organization. Directory groups arrive from the identity provider over SCIM and appear in the scope bar of the Config page.

**Choosing the method.** Claude Code is a product switch that is off until a level turns it on. The approach is to leave it unset above the group and enable it for the group. Dana finds an off that was saved earlier at the tenant. It would take priority over the group's on, so she resets it before continuing.

**Covering every organization.** On the tenant Config page she picks Dev Pilot in the scope bar, turns Claude Code on, chooses **Must use this value**, and saves. With this lock, no organization's own value can override the group's. She considers locking Claude Code off for non-members too, but that lock would catch Dev Pilot as well. An organization may therefore still turn Claude Code on for its own people.

**One member is missing it.** Sam is in Dev Pilot and also in "Managers", which ranks higher and has one organization group setting in Sam's organization. That one setting counts as configuration. Only one group applies per person, the highest-priority one with any configuration, so Sam receives the Managers settings and Dev Pilot is ignored for him.

**Delivery.** The Claude Code command-line tool applies its settings when it starts and on an hourly poll.